A student who hands in work produced with AI help must still be able to explain it, apply it and stand behind all of it, and must stay within academic policies. AI assistance creates no exception to this. The AI Fluency for Students course on Claude Academy groups these obligations under Diligence, which joins Delegation, Description and Discernment in the 4Ds framework applied to learning.